The fallback model, meaning the Claude model that answered after another model refused, can also receive the conversation's later turns. Claude Platform recommends this as a way to control spend. Sending those turns back to the first model makes an attempt that is likely to be declined again, and a refusal can be billed on top of the retry. The trade-off is giving up the first model for those turns. If Claude Opus 5.5 declined and Claude Opus 4.8 answered, later turns go to Claude Opus 4.8.